Initialization with a fresh credential succeeded, the credential has been revoked, and a sightseeing bus company's developer is ready to call the route-planning repair finished. One question is still open.

After running setup with a new token on a Claude Enterprise MCP tunnel, the developer checks whether the install has to switch to a certificate authority (CA) that setup added. The check is skipped only when setup interrupted a CA replacement.

An Owner looks under **Certificates** on the tunnel's page, opened from **Organization settings > Tunnels** in claude.ai. If the install worked before and setup added a new CA there, the stored CA was lost. The developer then switches to the new CA, using OpenSSL 3, in the cluster on Helm or on the first host on Docker Compose. On a research preview tunnel, these steps hold only for release 3.0.0 or later.